A message thread (beta) on the Claude Messages API is best-effort and expires 5 minutes after its last request, so a continue request sometimes fails and the whole conversation has to be sent again. Applications built on the thread helper in Anthropic's SDKs get that recovery without writing it: the helper resends its in-memory conversation one time. The errors that trigger this single replay are `thread_continue_in_flight`, `thread_already_continued` and `thread_not_found`.